To keep sessions from losing `/workspace` to the idle limit after a pause on self-hosted Claude Managed Agents, their idle time has to be reset. Timing matters for a paused agent: its status should be `paused`, no longer `pausing`, and the reset should come right before the unpause. The method is for an administrator to send every idle or `paused` session an update session request that changes nothing.